**Worked example: following the keys through a Claude Code session in vim mode**

Priya has enabled vim mode through the Editor mode setting in `/config` and is not using screen reader mode.

1. She is typing at the prompt in INSERT mode and presses Escape. Claude Code moves her to NORMAL mode. The `chat:cancel` action does not run, because vim mode uses Escape for the mode switch.
2. In NORMAL mode she presses `/`. History search opens, the same view that Ctrl+R brings up in standard mode. Pressing `?` in NORMAL mode would have displayed the help menu instead.
3. Later, Claude asks a question, and she focuses the `Other` row to write her own answer. The row starts in INSERT mode, as it does on every focus outside screen reader mode.
4. The `Other` row is a text field inside a dialog, so the plain characters she types go into it. Her keybindings still respond to three kinds of input here: non-character keys such as Enter, Escape, Tab and the arrows; any key combined with Ctrl, Alt or Cmd; and the second keystroke of a chord, a key sequence already under way.
5. She changes her mind and presses Escape. The question stays open and the row switches to NORMAL mode. Had she been partway through a vim command, Escape would have dropped that command.
6. She presses Escape again in NORMAL mode, and Claude Code cancels the question.